**Legacy git proxy warnings on a Claude Code self-hosted runner**

Operators of a Claude Code self-hosted runner may see a warning printed for every session whose clone still goes through the legacy git proxy. That warning arrived on September 9, 2026 with Claude Code 2.1.267, together with a second change: the server learns at registration time that the runner uses the option. Both behaviors belong to the runner flag `--use-anthropic-git-proxy`.